**Should I persist `next_page` as my checkpoint for Safety Cases polling?**

*I planned to save the paging token from Anthropic's Safety Cases API in a database and resume from it tomorrow.*

Don't carry it across runs. The `next_page` value, which you send back as `page`, is valid only inside the one list result that produced it. If you send it with different filters or a different order, the Safety Cases API (a beta part of the Compliance API) rejects the request with a 400 error. Use `next_page` during a single run to read all pages, then discard it. The value to save between runs is the largest `updated_at` you have read, sent as `updated_at[gte]` when the next run begins.